Company policy at Mei's firm blocks third-party apps on GitHub, so the official Claude app is off the table, and she needs a checklist for running Claude under an app the company owns. Manual setup of a custom GitHub App for the Claude Code Action takes five steps. First, she creates the app. Second, she scrolls to "Private keys", clicks "Generate a private key" and downloads the `.pem` file, which must be kept secure. Third, she opens the app's settings page, clicks "Install App" and selects the repositories where Claude will be used. Fourth, she adds the app credentials as repository secrets. Fifth, she updates the workflow file so that it uses the custom app.